Must a notification route reply with one particular success code? A developer adding a setlist-planning agent to a touring band's logistics site asks because every route in the app answers `200` with a short body, while a sample handler she copied answers `204` with an empty one.

For Claude Managed Agents webhooks, the signed POSTs that Anthropic sends to a registered HTTPS endpoint, any status in the 2xx range acknowledges the delivery. Both `200` and `204` qualify, so she can keep the house convention. In Flask with the Python SDK:

```python
try:
    event = client.beta.webhooks.unwrap(
        request.get_data(as_text=True),
        headers=dict(request.headers),
    )
except Exception:
    return "invalid signature", 400

handle(event)
return "ok", 200
```

The `400` for a failed signature check is outside that range, so it acknowledges nothing. Deliveries can be retried, so `handle` should skip any `event.id` it has already seen.